The Claude Enterprise Analytics API gives organizations on Claude Enterprise programmatic usage and cost reporting. It returns per-user engagement data and Claude Code metrics, namely commits, pull requests and lines of code, and it includes usage and cost endpoints. It is distinct from the Admin API, which covers programmatic management of the organization rather than reporting.